To connect Zoom Video SDK audio callbacks on Windows to its capture code, the Zoom plugin's Raw Audio Capture example first brings in a header and a namespace macro:

```cpp
#include "zoom_video_sdk_delegate_interface.h"

USING_ZOOM_VIDEO_SDK_NAMESPACE
```

A class then owns an `AudioCapture` object, allocating it on construction and deleting it on destruction. `onMixedAudioRawDataReceived` passes its data to `OnMixedAudio`, and `onOneWayAudioRawDataReceived` passes data and user to `OnUserAudio`. That owning class, a subclass of `IZoomVideoSDKDelegate`, is named `MyDelegate`:

```cpp
class MyDelegate : public IZoomVideoSDKDelegate {
```